Owen Gallagher is adding a Stop button to a research app so users can abort a slow tool call. His earlier version talked to a local Model Context Protocol (MCP) server over the stdio transport and sent `notifications/cancelled`. The app now reaches a remote server over Streamable HTTP in MCP revision 2026-07-28, and he plans to POST the same message.

He should close the stream instead. On Streamable HTTP, closing the Server-Sent Events (SSE) response stream is itself the cancellation signal, and no `notifications/cancelled` message is expected. That message is the only client-sent notification in the core protocol, and it is used only on stdio. Revision 2026-07-28 therefore defines no client-to-server notifications over Streamable HTTP at all.

Owen wires the Stop button to close the SSE response stream of the running request and keeps `notifications/cancelled` for his stdio code path.